**Decision guide: getting a tool into business-pulse**

Business-pulse is a skill in Anthropic's small-business plugin that assembles a one-page snapshot of a business from connectors, the links between Claude and the owner's tools. These questions cover how a given tool gets into that snapshot.

**Is the tool one of the five ledgers?** MYOB, NetSuite, QuickBooks, Xero and Zoho Books each feed Cash & Finance, and the skill treats them as peers. Their mapping is in `reference/v2_sources.md`.

**Are two ledgers connected?** Then the owner picks one as the source of record for totals.

**Is it another connector the skill names?** The exact mapping from connector tool to metric, with fallbacks, is in `reference/data_sources.md`. Known failure modes, including QuickBooks states, Gmail auth and Slack write, are in `reference/gotchas.md`.

**Is the tool not connected, or not listed at all?** The skill calls its named connectors "the tested paths, not a wall." If the owner wants the flow to use such a tool, Claude is told to offer a second skill, `build-connector`. As business-pulse describes it, `build-connector` looks in the connector directory first and connects through Zapier otherwise. It never hand-builds against a raw API.

**What happens once the connection exists?** The new tool joins business-pulse like any other optional connector, and the same approval gates apply to it. Two other files shape the output itself: `reference/thresholds.md` holds the green, yellow and red cutoffs, tunable per owner, and `reference/output_template.md` holds the exact markdown structure, which is not to be deviated from.